`rbac_group_name` gives the resolved display name of a role-based access control (RBAC) group in responses from the Claude API's beta List User Activity endpoint (`GET /v1/organizations/analytics/users`). It accompanies `rbac_group_id`, the tagged `rbac_group_...` identifier on rows grouped by `rbac_group_id`, when name resolution is available. The name is null if the group has been deleted or if it could not be resolved, and `rbac_group_id` remains the stable key. Calling the endpoint takes a Claude Enterprise plan and an API key with the `read:analytics` scope.